**Where the report-builder skill gets its numbers**

Anthropic's small-business plugin, published in the anthropics/knowledge-work-plugins repository on GitHub, includes a skill called report-builder. One of its reference files, `reference/data_sources.md`, maps each report metric to a connector, meaning a connected business tool that supplies the data. The file opens with a rule about retrieval: Claude is to pull everything in one parallel batch and never serially.

The accounting ledger is the spine of most small-business reports. Five ledgers are supported as peers: MYOB, NetSuite, QuickBooks, Xero and Zoho Books. Whichever one the business has connected supplies the figures, and amounts carry the business's currency code. The metric families are written against QuickBooks report names. Revenue by location or class comes from the Profit and Loss report (P&L) with a class or location split. The balance sheet gives the cash position, the sales by product summary gives sales by product, and the P&L payroll lines give payroll expense. Accounts receivable (AR) aging comes from the AR aging summary, which is always constrained.

HubSpot covers pipeline and customers. Deal counts by stage come from CRM deals search, and win rate and cycle time come from deals that have close dates and outcomes. Weighted pipeline is deal value times stage probability. New contacts and lead sources come from contacts with a create date and source property, and deal owner performance comes from grouping deals by owner.

For anything grouped by product, the skill names Shopify as the best choice. It supplies orders, SKU-level revenue, variant performance, fulfillment status and refunds. Cost of goods sold (COGS) usually is not in Shopify, so margin metrics need QuickBooks or an uploaded cost file.